# Questions About Reading Context Editing Results

Context editing is a beta capability of the Claude API, enabled with the `context-management-2025-06-27` beta header. It clears older material from a conversation on the server before the prompt reaches Claude. The application's own copy of the history stays unmodified, so the response is where a developer learns what happened.

**How can I tell whether anything was cleared?**
Look at the `context_management` field of the Messages API response. Its `applied_edits` array lists the edits that were applied to the request, each with statistics on the content and input tokens removed.

**Do both strategies report the same fields?**
They share two fields and differ in one. Every entry carries `type` and `cleared_input_tokens`. An entry for thinking block clearing (`clear_thinking_20251015`) adds `cleared_thinking_turns`, and an entry for tool result clearing (`clear_tool_uses_20250919`) adds `cleared_tool_uses`.

```json
"context_management": {
  "applied_edits": [
    {
      "type": "clear_thinking_20251015",
      "cleared_thinking_turns": 3,
      "cleared_input_tokens": 15000
    },
    {
      "type": "clear_tool_uses_20250919",
      "cleared_tool_uses": 8,
      "cleared_input_tokens": 50000
    }
  ]
}
```

Here three turns lost their thinking and eight tool uses were cleared, for 65,000 input tokens in total.

**I stream my responses. Where is the field?**
In a stream, the applied edits arrive in the final `message_delta` event, next to that event's `delta` and `usage` objects. A handler that only collects text as it arrives needs to read that last event as well.

**Why does the tool count look lower than I calculated?**
Some tool calls are exempt from clearing. No configuration option of `clear_tool_uses_20250919` clears a tool call that the application answered with `status: "running"`, and none clears that call's results. The strategy's five options are `trigger`, `keep`, `clear_at_least`, `exclude_tools` and `clear_tool_inputs`, and the exemption holds for all of them.